Skill Studio is a tool Accenture built for Cox Communications in which business users document tacit knowledge as reusable skills. Cox's pilot go-to-market agent calls on these skills when it needs them; one covers how to interpret competitive data and formulate actions from it. Anthropic's June 29, 2026 case study notes that the majority of the skills are optional for the agent, which can also modify them over time as it optimizes its actions and learns from its results.